**Giving a managed MCP server a secret without exposing it**

Suppose an administrator's fixed MCP server set for Claude Code includes a server that needs an API key. Writing the key into an `env` block would expose it, because every account on the machine can read the deployed `managed-mcp.json`. To pull the value from each person's own environment, use `${VAR}` expansion. To have people sign in under their own identity, use OAuth or per-user headers. When the credential should be produced at the moment Claude Code connects, the mechanism is `headersHelper`.